A moving company's Go developer sketches an agent that plans truck loads, with the work running on the company's own machines. His estimate assumes a ready-made worker, an environment key and an MCP tunnel. The company uses Claude Models on Google Cloud (Anthropic managed), the Anthropic-operated Claude API reached through a Google Cloud project.

Managed Agents does work on this platform, through its Google Cloud SDK client, which is in beta:

```go
import "github.com/anthropics/anthropic-sdk-go/v2/googlecloud"

client, err := googlecloud.NewClient(ctx, googlecloud.ClientConfig{})
```

All three assumptions in the estimate fail, however. MCP tunnels aren't available on this platform. The pre-built workers don't apply, and neither do the setup steps for environment keys. A self-hosted worker is code that the developer writes himself, so the estimate needs time for it. The CLI command `ant beta:worker` isn't supported on the platform either.